With CloudTrail data events turned on for a customer-held Enterprise Frontier Safeguards (EFS) S3 bucket, each delete that a role makes is recorded with the role and a label for its purpose; lifecycle expiry is not in those events. The label exists because each role demands one before Anthropic can assume it. Media erasure takes `anthropic-efs-purge`, verify takes `anthropic-efs-verify`, ingest takes `anthropic-efs-ingest` and read takes `anthropic-efs-read`. Maintenance takes one of four: `anthropic-efs-maint-manifest`, `anthropic-efs-maint-rewrite`, `anthropic-efs-maint-reclaim` or `anthropic-efs-maint-backstop`. The trust policies in the CloudFormation template enforce the label through `sts:SourceIdentity`.